**Q: Do permission policies still apply when a Managed Agents script makes the tool call, or only when the agent calls a tool directly?**

They apply. Claude Managed Agents (beta, header `managed-agents-2026-04-01`) has async tools, where the agent calls its tools from scripts, and permission policies cover each call that a script makes. A call that needs confirmation doesn't start until you allow it. The wait is narrow, though: only the code that needs that call's result has to pause. If a script makes three calls and one requires your confirmation, that one stays unstarted, and code that doesn't depend on its result isn't required to wait.